If Claude Managed Agents sample code in PHP builds a typed object without naming its type, as the call below does, it assumes a recent SDK. Older releases of the Anthropic PHP SDK require a `type:` argument on most, though not all, `::with()` calls. The boundary is PHP SDK 1.0.0: Anthropic's examples need that version or a later one.

```php
use Anthropic\Beta\Agents\BetaManagedAgentsAutoPolicy;

$policy = BetaManagedAgentsAutoPolicy::with(); // no type: argument
```